A teacher in mid-lesson has to spot certain items at a glance, so Claude is told to separate them from the surrounding script in a Claude Doc. The form is a standalone block, which may be a one-cell table or a quote block, and the first line carries the label in bold. An item of this kind is called a `callout` in `k12-lesson-differentiation`, one of the agent skills included with Claude for Teachers.